Which turn loop an agent runs in anthropics/commerce-agents is picked from the model, and the name responsible for that choice is `append_only_history`. Settings for an agent's identity, models, budgets, capabilities, memory, caps and long sessions are gathered in `BaseAgentConfig`. A developer looking for either one will find it in `config.py`, a module of `commerce_common`, the package of mechanisms that the repository's shopping and merchant agents both build on.